**Am I right that the main guide of the research-agent demo's pdf skill hands PDF form filling off to a separate file?**

Yes. The `pdf` skill in the research-agent demo of the anthropics/claude-agent-sdk-demos repository tells Claude, when a PDF form needs filling out, to follow the instructions in the skill's forms.md file. Its quick reference table names pdf-lib, a JavaScript library, or pypdf, a Python library, as the best tools for the task. Where other rows of the table give a command, a code snippet or a short note, the row for filling forms says "See forms.md".